**I set up the Sentry triage Managed Agents quickstart from anthropics/claude-quickstarts and left the cron running overnight. I figured the morning report would show up in my inbox, but nothing came. Is it supposed to email me?**

No. `TRIAGE_REPORT.md` lands in the session's files, not in an inbox. The agent writes it to `/mnt/session/outputs/`, which the Files API captures automatically. For delivery, the quickstart's production notes describe three steps: register a webhook for the `session.status_idled` event, download the report, and post it to Slack. Indexing of output files can lag 1-3 seconds after the session goes idle, which is why the quickstart's own `run_now.py` retries an empty file list a few times before giving up.